# Forum answer: "No error came back, so why is Claude's answer half a sentence?"

**Question.** I call the Claude Messages API from Python with `claude-opus-5-6` and `max_tokens=10`. The request succeeds, but the text breaks off.

**Answer.** Errors only tell you that a request couldn't be processed. Yours was processed, and the explanation is in `stop_reason`, which every successful response includes. It takes one of nine values: `end_turn`, `max_tokens`, `stop_sequence`, `tool_use`, `pause_turn`, `refusal`, `model_context_window_exceeded`, `schema_enforcement_failed`, or the beta `server_timeout`. Check it to choose among using the output as-is, continuing the conversation, retrying, and falling back to another model.

With a limit of 10 tokens, look for `max_tokens`, meaning that the response hit the cap in your request. You can raise `max_tokens` or continue the response. This version raises it and separates a cut-off answer from a completed one:

```python
client = anthropic.Anthropic()

response = client.messages.create(
    model="claude-opus-5-6",
    max_tokens=1024,
    messages=[{"role": "user", "content": "Explain quantum physics"}],
)
if response.stop_reason == "end_turn":
    for block in response.content:
        if block.type == "text":
            print(block.text)
elif response.stop_reason == "max_tokens":
    print("Response was cut off at token limit")
```

`end_turn` is the value you'll see most often, and it means that Claude finished naturally. Two exceptions matter as your code grows. If you adopt async tools, a call that you answered with `status: "running"` may still be going when the turn ends; this sample doesn't wait for it, and you have to send the result once it's ready. If you enable Resumable Messages (beta), handle `max_tokens` by that feature's steps.